A non-streaming Messages call in TypeScript can fail before anything reaches the Claude API. One cause is the long-request check in the Anthropic TypeScript SDK, which refuses to send a request that it estimates could take more than 10 minutes. That estimate is derived from `max_tokens`, and the cutoff is 21,333: anything higher trips the check, provided no `timeout` has been configured. The exception raised is `AnthropicError`, the class used when the SDK itself fails, so a check for `APIError` doesn't match it.